"How do I get into Anthropic's Cyber Verification Program if I only use Claude through your product?" The question comes from a customer of a network-monitoring tool built on the Claude API. The tool's developer considers building an application form and emailing the answers to Anthropic.

Claude Platform already has a route for this. The person asking is an end customer, meaning a customer who uses Claude through the developer's product or platform. When an end customer wants to use an Anthropic program through that platform, the developer sends them a link to the Verification Portal. The Cyber Verification Program is one example of such a program. Sending the link is among the tasks related to user profiles, the Claude API feature that lets Anthropic tell each end customer's traffic apart from the developer's own usage and from other end customers' traffic.